# Worked example: rating one Claude Messages API request, setting by setting

Suppose a single `/v1/messages` request extracts fields from an equipment manual into JSON. It carries an inline PDF, `thinking` with `display: "titles"`, an `effort` value, `speed: "fast"`, and a tool marked `strict: true`. Each piece has its own rating for zero data retention (ZDR, Legacy or the beta EFS) and for HIPAA readiness.

**The PDF.** Sent inline, it is eligible for both. Had it been supplied through the Files API, the HIPAA eligibility would not apply.

**Thinking, effort and speed.** `thinking`, adaptive thinking and `effort` pass both columns. Fast mode does too: it is the same Messages API endpoint with faster inference, and the speed setting does not affect ZDR.

**The strict tool.** Strict tool use shares its grammar pipeline with structured outputs. That pipeline stores no prompts or outputs and caches only the JSON schema, for up to 24 hours since last use. The rating is "Yes (qualified)" for ZDR, meaning a bounded technical artifact is briefly retained, and "Yes" for HIPAA. Schema definitions must not contain protected health information (PHI).

**The titles.** Thinking titles are ZDR eligible and not HIPAA eligible. If a HIPAA-enabled organization sends the `thinking-display-titles-2026-12-01` beta header, the API returns a 400 error.

**Result.** Every piece is ZDR eligible, one of them with a qualification. For a HIPAA-enabled organization, removing `display: "titles"` and its beta header leaves only HIPAA-eligible features. The HIPAA Implementation Guide remains the place to check what a BAA covers.

Two conditions depend on the model. Under EFS ZDR, a customer-managed key turns off structured outputs with Claude Fable and Claude Mythos models. Under Legacy ZDR, a "Yes" applies to a Covered Model (one that otherwise requires 30-day retention) only when the organization qualifies to use that model under Legacy ZDR.